**Incident review: a rerun importer that stopped at the first recipe**

**Background.** A meal-planning agent on Claude Managed Agents uses a memory store, which is workspace-scoped memory that lasts across sessions. An importer loads one memory (a text document) per recipe through the beta memory API, using `anthropic-beta: agent-memory-2026-07-22`.

**What happened.** After some ingredient lists were corrected, an engineer ran the importer a second time. Its first request was:

```http
POST /v1/memory_stores/{memory_store_id}/memories

{"path": "/recipes/lentil-soup.md", "content": "Lentil soup, serves four."}
```

The API answered HTTP `409` and the job exited.

**Cause.** The importer assumed that CreateMemory (`memories.create` in the SDK) would replace whatever sat at the `path`. It does not overwrite. An occupied path produces `memory_path_conflict_error`, and the error's `conflicting_memory_id` names the memory already there.

**Contributing factor.** The job logged only the status code, and the memories API has two errors that share `409`. `memory_path_conflict_error` reports a create aimed at a path in use, whereas `memory_precondition_failed_error` reports an update whose `content_sha256` precondition did not match.

**Fix.** Creates are addressed by `path`, but updates are addressed by the memory's `mem_...` ID. On a path conflict, the importer now takes `conflicting_memory_id` and calls UpdateMemory with it:

```http
POST /v1/memory_stores/{memory_store_id}/memories/{memory_id}

{"content": "Lentil soup, serves six."}
```

The verb is `POST`; UpdateMemory is neither a `PATCH` nor a `PUT`. The same call accepts a new `path` to rename the memory, alone or together with new `content`.

**Follow-up.** The importer now records the error type next to the status code.